**Effort changed unexpectedly after the history was replaced**

An agent raises its effort level midway through a debugging session by means of a system message, compacts, and finds later turns running at a different level. With on-demand compaction in the Claude API (beta, `compact-2026-09-04`), a level set inside the summarized range is lost. Turns use the request's top-level `output_config.effort`, or the model default when none is given, until another message sets one. The fix is to send a fresh `role: "system"` message immediately after the next new `user` turn and retain it. The setting being restored is per-message effort.